Analyzing data, checking papers, and making figures with Claude are covered by the skills of the **Claude Science** plugin, whatever the field of research. At setup, that plugin appears as the set named **Claude Science: Research and analysis**, one of two sets a user can choose to add. Anyone planning to run a Claude Science analysis needs to have that set added, since an analysis depends on it.